**Identifying hashed folders on a Mac**

Folder names in the Claude Office add-in's macOS storage are salted hashes, so a name alone does not say which site's data is inside. The answer is in a plaintext file called `origin` within each one, since a subfolder corresponds to a single web origin. History is also split by Office app, because macOS gives each app a separate sandbox container. Excel's hashed subfolders, as documented in the claude-for-msft-365-install plugin's export-data guide, are found under:

```
~/Library/Containers/com.microsoft.Excel/Data/Library/WebKit/WebsiteData/Default
```